A short delay followed by a second **Refresh** is the right response when a newly created Claude Platform organization doesn't get linked to a cloud account in Anthropic's Verification Portal. The delay is a matter of a few minutes, and the advice holds only for an organization that was created recently. The message that points to this fix, shown after refreshing the linked cloud account, reads “No Claude Platform organization was found for this account”.